Effort is a setting for Claude, used in Claude Chat and Claude Cowork, that controls how thoroughly Claude works through a task on its own before it returns an answer. The setting does not fix one amount of work for every request. Claude continues to size its work to the problem in front of it, and the effort level moves that baseline up or down.